**For a long-running Claude agent, I assumed Anthropic's line was that memory has to come from a retrieval system built around the model. Isn't it?**

No. Anthropic's April 2026 agent harness article acknowledged that long-running agents can exceed the limit of a single context window, but it treated reliance on retrieval infrastructure around the model as a common assumption worth questioning. It said much of Anthropic's work had focused on giving Claude simple ways to choose for itself what content to persist.

The article described two such ways. Compaction lets Claude summarize its past context to maintain continuity on long-horizon tasks. A memory folder lets Claude write context to files and read them later as needed.